Ingrid is the only technical employee at a museum, and she must show the director an overview of a new system for visitor audio guides. The requirements are settled. She now needs the broad picture, without field-level detail, and is unsure what it should contain.

In the Engineering plugin from Anthropic's knowledge-work-plugins repository, the system-design skill calls this stage High-Level Design, the second of its five steps. It covers four items: a component diagram, data flow, API contracts and storage choices.

For Ingrid, the component diagram would show the visitor app, the content service and the staff upload tool. Data flow would trace a recording from upload to playback. API contracts would state what those parts exchange, and storage choices would settle where audio files and exhibit records live. Finer work, such as data model design, belongs to the next step, Deep Dive.